`token_endpoint`, `issuer`, `audience`, `subject` and `scope` can each be up to 4,096 bytes on a Claude Tag Bundle credential, and `jwt_lifetime_seconds` must be 1–3,600. The Claude Tag API (beta, Claude Enterprise organizations only) returns `400` with no error code outside these limits. This Python request adds an `oauth2_jwt_bearer` credential whose JSON Web Token (JWT) is valid for 600 seconds:

```python
from pathlib import Path

import anthropic

client = anthropic.Anthropic()

credential = client.beta.organization.claude_tag.bundles.credentials.create(
    "capp_011CZkZjLP1cWxj5EtMmdgbq",
    display_name="Customer records",
    allowed_hosts=["crm.example.com"],
    auth={
        "type": "oauth2_jwt_bearer",
        "private_key": Path("private-key.pem").read_text(),
        "token_endpoint": "https://login.example.com/oauth2/token",
        "issuer": "crm-client",
        "audience": "https://login.example.com",
        "jwt_lifetime_seconds": 600,
    },
)
```